Rafael, who runs a one-person bookkeeping software business, forgot that he had already linked his calendar service on claude.ai. While setting up a new laptop, he tried adding it from the terminal, and Claude Code printed `Your claude.ai account already has a connector`.

The command was `claude mcp add --web`, which adds a remote MCP (Model Context Protocol) server to a claude.ai account as a connector. Connectors live on the account, so the one he added earlier is still there.

Most messages from this command end it, but after this one the command continues. Rafael goes on to the claude.ai page. If claude.ai says the address is already added, he connects that existing connector instead. Once it is connected, he runs `/reload-plugins` in an open Claude Code session or starts a new session, then runs `/mcp` to check that it is listed.